**When a cease-and-desist letter asks for too much**

A sender who claims all sales although just one channel touched the asserted right is demanding more than the conduct supports. The recipient gains from this in two ways: the sender loses leverage, and a §43(a)(1)(B) or unclean-hands counter becomes stronger. That is the view taken by the cease-desist skill in the ip-legal plugin of Anthropic's claude-for-legal repository, which lists overbreadth among the points Claude examines in a received letter.